**Q: My project lives on a network share. I assumed I could point a `claude-cli://` link's `cwd` at the UNC path, or use something like `../project`. Is that okay?**

Neither will work. In a Claude Code deep link (a `claude-cli://open` URL that starts a terminal session), the `cwd` parameter sets the working directory and takes an absolute path. Claude Code rejects these values:

- Network and UNC paths
- Paths that contain `..` segments
- Paths that contain invisible or bidirectional control characters

Give it a full local path with no `..` in it:

```text
claude-cli://open?cwd=/workspace/payments
```

If the project is cloned locally in different places by different people, the `repo` parameter, which takes a GitHub `owner/name` slug, is the other way to set the directory.